**Retiring a relay script**

For a board-game publisher's rules checker, a developer maintains a relay: take the output of the agent that finds contradictions, build a prompt from it, and decide whether a second agent should draft errata. Every new rulebook format means more glue code.

Dynamic workflows in Claude Managed Agents (beta) move that coordination into a workflow, a program that the session's agent writes and the server runs in the background. The program takes each next step by itself. It receives every agent's result, determines which agents run next, writes their prompts, and can pass one agent's result on to another, such as contradictions going to the errata writer.

One consequence deserves attention. Results go to the program, not to the agent that the session runs. That agent normally gets a turn to read what the run did once the run ends.